**Corporate proxy wants `X-Api-Key`. Steps for `ant`?**

There are two steps, because the `ant` CLI sends your Claude API key in the `Authorization` header. First, add the key as a line in `ANTHROPIC_CUSTOM_HEADERS`, the environment variable for extra request headers. Second, unset `ANTHROPIC_API_KEY` and `ANTHROPIC_AUTH_TOKEN` so that `Authorization` isn't sent as well.

```bash
unset ANTHROPIC_API_KEY ANTHROPIC_AUTH_TOKEN
ANTHROPIC_CUSTOM_HEADERS="X-Api-Key: <key>" ant models list
```

Replace `<key>` with your key. One exception matters if you use named profiles: with `--profile`, the `X-Api-Key` line is ignored unless you pipe a key or token to the command. Custom headers need the latest version of `ant` and are not available on Claude Models on Google Cloud (Anthropic managed).